**Investigating failed Cowork requests to Claude**

When one of Cowork's API requests to Claude fails, the OpenTelemetry export available to Team and Enterprise organizations records the failure. The message is in `error`, the status in `status_code`, the model in `model`, and the elapsed milliseconds in `duration_ms`. For retried requests, `attempt` gives the attempt number, and `speed` reads `"fast"` or `"normal"`. The standard attributes, `event.timestamp` and `event.sequence` are present as well. Queries for these failures should filter on the event name `api_error`.